**Decision guide: where does this change go in the OpenShell quickstart?**

The NVIDIA OpenShell quickstart for Claude Managed Agents (in anthropics/claude-quickstarts) gives every session its own policy-governed sandbox. `start.sh` builds the sandbox image and starts the poller that claims sessions, and `on-work.sh` creates each sandbox. Find your need below.

**The agent lacks a tool.** Add the package to the `Dockerfile`. If you are tempted to drop `USER sandbox` while editing, keep it: OpenShell will not run a workload as root. The image is rebuilt when you restart `./start.sh`, and you then need a new session.

**The agent needs skills.** The demo does not cover them. Its advice is to bake the skill files into the image.

**The agent needs a memory store.** This is not covered either. The sibling quickstart in the `docker-memory` directory is the place to look.

**The agent definition has to change.** Edit `agents/openshell-demo.md` and run `ant apply --yes .`. A new agent version is published as a result.

**File or network permissions have to change for future sessions.** Edit `policy.yaml` and create a new session. `on-work.sh` reads the file each time it creates a sandbox, so existing sandboxes do not pick up the edit.

**Sandboxes need CPU or memory caps.** No limits are set out of the box. Launch with the flags in `SANDBOX_CREATE_ARGS`, which are passed on to `openshell sandbox create`:

```sh
SANDBOX_CREATE_ARGS="--cpu 2 --memory 4Gi" ./start.sh
```

Check the host first. On rootless Docker without cgroup delegation, both flags are accepted and neither limit is enforced.